A backend engineer at a logistics company is writing a cleanup tool that removes outdated revisions of the company's skills. He plans to check each skill identifier against a fixed pattern and store it in a column sized to the IDs he has seen so far.

That design is fragile. In the Claude API's Delete Skill Version endpoint, `DELETE /v1/skills/{skill_id}/versions/{version}`, the path parameter `skill_id` is a string that serves as the unique identifier for the skill, and the format and length of these IDs may change over time. A check built on today's shape could later reject a valid ID, and a narrow column could cut one short. The tool holds up better if it keeps `skill_id` as a string and places it in the path exactly as it was received.